A pathology researcher named Dr. Okafor has gene expression measured at positions across tumor tissue slices. Each position mixes signals from several kinds of cells, and she wants to estimate which cell types contribute where. So far she has been comparing marker genes by eye.

Her task is spatial transcriptomics deconvolution, and the scVI-Tools skill bundle for Claude covers it with four methods: DestVI, Tangram, cell2location and Stereoscope. The bundle is a single skill for deep learning-based single-cell analysis using scvi-tools and the scVerse ecosystem, and it is aimed at researchers who need guidance on model selection, parameter tuning and best practices. Dr. Okafor downloads the scvi-tools skill as a ZIP file, adds it to Claude.ai or Claude Code, describes her tissue data, and asks Claude which of the four methods to start with.